Safety Case responses in Enterprise Frontier Safeguards (EFS) aren't always the platform's to send. When a platform that offers EFS to its customers on Claude Platform tries to respond to a Safety Case and receives a 403 error, it should check where that case is reviewed. If the customer reviews that Safety Case from their own bucket, the platform leaves the response to the customer.